**Q: Is it `environmentId` or `environment_id` when starting a Claude Managed Agents session from PHP? And what else goes in besides the agent?**

Neither spelling: the named argument is `environmentID`, with both letters of `ID` capitalized. The minimal session call in the PHP SDK (1.0.0 or later, Managed Agents beta) adds three arguments to `agent:`. They are the environment's ID, `asyncTools:` set to `['type' => 'enabled']`, and a `title:` string.

```php
$session = $client->beta->sessions->create(
    agent: ['type' => 'agent', 'id' => $agent->id, 'version' => $agent->version],
    environmentID: $environment->id,
    asyncTools: ['type' => 'enabled'],
    title: 'Quickstart session',
);
```

`$environment` comes from an earlier `$client->beta->environments->create()` call, and `$agent` from `$client->beta->agents->create()`.